Material going straight to a client is treated differently from an advisor's own meeting prep. A brief on a household's alternative investments is written for the advisor and has not been cleared as client communication, so whenever some portion of it will be shared directly with the client, Claude recommends a pass through /compliance beforehand. This instruction comes from the output step of /alts-brief in Anthropic's Claude for Financial Advisors plugin.